Some pleaded counts have no ready-made list of elements to start from. In that case the instruction is to work straight from one of three documents: the jury instruction, the statute, or the complaint's allegations. This fallback is needed because the baseline lists cover only recurring counts and make no claim to completeness. It is written into `element-templates.md`, the template library of the claim-chart skill in the Litigation Counsel plugin of Anthropic's claude-for-legal GitHub repository.